**Why an integer field gets an integer under `strict: true`**

Suppose a tool schema in the Claude API declares `"revision": {"type": "integer"}` and Claude is about to write the value. With no enforcement, the candidates include `3`, `"3"`, `three`, `3.0` and `null`. With `strict: true` on the tool, only `3` among those can be picked. The other four are ruled out because the API has already compiled the JSON Schema into a grammar, a rule set listing the tokens that may follow at every position, and token selection is limited to what that grammar allows. This technique, which powers strict tool use, is called grammar-constrained sampling.